# Glossary: identifiers you meet on Claude Platform on AWS

These names appear in request headers, IAM policies, and bills for Claude Platform on AWS, where Anthropic operates the stack and AWS supplies authentication, access control, and billing.

**`anthropic-workspace-id`**: The header that names the workspace an inference or resource request targets. Its value is a workspace ID, which starts with `wrkspc_` and continues with an alphanumeric identifier, as in `wrkspc_01AbCdEf23GhIj`.

**Workspace ARN**: The handle that AWS IAM policies use to allow or deny a specific workspace, the platform's primary IAM resource. It ends in the same ID that the header carries:

```text
arn:aws:aws-external-anthropic:us-west-2:123456789012:workspace/wrkspc_01AbCdEf23GhIj
```

The segments after the service name are the region, the account ID, and `workspace/` with the workspace ID.

**`aws-external-anthropic:AssumeConsole`**: The IAM permission behind Claude Console sign-in. Assume a role that has it, open the Claude Platform on AWS page in the AWS Console, choose **Admin** or **Developer**, and click **Sign in**. The AWS Console issues a JWT and sends you to `platform.claude.com`. Your Claude Console user is provisioned just-in-time the first time you do this.

**`aws-external-anthropic:Capability`**: What an IAM condition tests, with the value `admin` or `developer`, to restrict which Claude Console role a principal can pick. The restriction works only if `AssumeConsole` is allowed solely in a statement with this condition. Any other statement that allows the permission, `aws-external-anthropic:*` for example, opens both roles.

**Claude Consumption Unit (CCU)**: The aggregated line item that AWS Cost Explorer shows. For detail, use the Claude Console, where the **Cost** page splits costs by model and workspace and the **Usage** page shows tokens by model, workspace, and dimension. Usage data can take a few minutes to appear after a request.